Repeatable, channel-driven growth is the first Launch stage exit criterion in Anthropic's guide "The Founder's Playbook: Building an AI-Native Startup." The guide says retaining users is not enough to meet it. The startup must also acquire users predictably, through specific channels whose unit economics are understood. In practice, CAC (customer acquisition cost), LTV (lifetime value) and payback period have to be numbers the founder knows and can defend.